**A hostname turned away by Claude Code's domain safety check**

A fetch in Claude Code can end without the target host ever being contacted. That happens when Anthropic's domain safety check, which the WebFetch tool runs before requesting a page, answers that the hostname can't be fetched. The refusal comes from the check and not from the website, because no request reached the website. The message for this outcome names the hostname, as in `Claude Code is unable to fetch from example.com`.